# Briefing for account managers: what you can tell a customer about EFS

Your company runs a platform on the Claude API and onboards customers to Enterprise Frontier Safeguards (EFS). When a customer asks whether they can have it, the honest answer depends on how far they have come.

**They have no direct agreement with us.** They can't be eligible, and we serve them as a customer without EFS. This question comes first in the eligibility check. After it come any criteria of ours that Anthropic approved in writing, and only then the match against Anthropic's eligibility list.

**They have a direct agreement but aren't on the list.** The answer isn't settled. We raise the customer with our Anthropic account team, and we treat them as a customer without EFS until Anthropic approves them.

**They have a direct agreement and are on the list.** You can say they are eligible and have nothing to complete with Anthropic. Avoid the word "approved" at this stage. Two things remain: we mark their user profile (the record that represents them to Anthropic) as eligible, and Anthropic makes its decision.

**We have marked them.** The decision usually takes seconds, but it can go either way, since Anthropic can decline a customer we marked.

**The status reads `rejected`.** Engineering sees this value in `programs.efs.status` on the user profile when the customer was declined or withdrawn. The customer is served without EFS. Please don't ask engineering to mark the profile a second time, because repeating the mark leaves the result unchanged.

The list itself is confidential, so it doesn't go to customers.